**How do I call the telemetry destination workspace list on Google Cloud?**

*Our setup is Google Cloud, Anthropic managed. What URL and credentials do I use to see the workspaces on a telemetry destination's list?*

On Google Cloud (Anthropic managed), List Telemetry Destination Workspaces is reached through `claude.googleapis.com`, and the bearer token is an access token printed by gcloud:

```bash
curl https://claude.googleapis.com/v1/projects/$ANTHROPIC_GOOGLE_CLOUD_PROJECT/locations/global/claudeOrganization/invoke/v1/organizations/telemetry_destinations/$DESTINATION_ID/workspaces \
    -H 'anthropic-version: 2026-10-21' \
    -H "Authorization: Bearer $(gcloud auth application-default print-access-token)"
```

The URL begins with your project and the `global` location, continues with `claudeOrganization/invoke`, and ends with the endpoint's usual path, `/v1/organizations/telemetry_destinations/$DESTINATION_ID/workspaces`. Set `$ANTHROPIC_GOOGLE_CLOUD_PROJECT` to your Google Cloud project and `$DESTINATION_ID` to the destination's ID, which has the form `tdst_...`.